Trip data, station maps and repair tickets leave a bike-share operator's Go service under random identifiers. The developer attaches all three to an agent session without choosing where they land, then wonders how the agent is supposed to tell them apart.

On a file resource in Claude Managed Agents (beta), the mount path is optional. Without it, the file is placed at `/mnt/session/uploads/<file_id>`. Make sure each uploaded file has a descriptive name, such as `repair_tickets.csv`, so the agent can identify it.

To choose the location yourself, set the field with the spelling for your SDK. It is `MountPath` in Go and C#, `mountPath` in Java and PHP, and `mount_path` in Python. The value should be absolute: `/repair_tickets.csv` places the file at `/mnt/session/uploads/repair_tickets.csv`.